Editing the top-level `system` field mid-session invalidates the prompt cache for everything after it, while appending a `{"role": "system"}` message keeps the cached prefix the same. Google Cloud developers can use the second approach, mid-conversation system messages, in the Messages API with Claude Opus 5.6, 5.5, 5 or 4.8, Claude Sonnet 5.6 or 5.5, Claude Haiku 5.5, Claude Mythos 5.2, 5.1 or 5, and Claude Fable 5.2, 5.1 or 5. All thirteen are listed under Claude Models on Google Cloud (Google managed).